**Q: `response.model_output` vanished from our Claude Code request spans after an upgrade. What dropped it?**

Look at the `OTEL_LOG_ASSISTANT_RESPONSES` environment variable. Claude Code 2.1.354 changed detailed beta tracing so that this value also leaves the `response.model_output` attribute off request spans:

```bash
OTEL_LOG_ASSISTANT_RESPONSES=0
```

There are two ways to keep the attribute. You can unset the variable, or you can set it to `1`:

```bash
OTEL_LOG_ASSISTANT_RESPONSES=1
```

The change applies to detailed beta tracing, so check that variable wherever you have that tracing in use.